# How to work with Presien's site data through Claude

Presien supplies safety intelligence to construction and mining operators, and its end users reach that intelligence through Claude. The steps below follow the setup described in Anthropic's Presien case study.

**Set up a Claude Project.** Presien provides starter instructions and pre-built Skills, which package repeatable workflows. Add them to your own Claude Project, connected to Presien's MCP server, the link between Claude and Presien's data. Users of /loop, Presien's agentic platform, also get pre-built agents. Interactions are contextualized to your fleet, sites and risk thresholds.

**Trigger a Skill.** CEO Mark Richards said Skills let Presien build repeatable workflows, "like generating a branded safety report or drafting a site escalation, that anyone on the team can trigger in seconds."

**Ask a direct question.** A safety manager can query /loop in plain language, for example: "Where are my highest risk activities across all sites this week and what should I do about it?" Analysis also happens without a question. When /loop identifies a cluster of high-risk detections, Claude pulls the relevant events, checks them against the company's documentation and determines the action needed.

**Issue one instruction for a multi-step task.** A safety manager can give a single instruction for a complex job, and Claude executes the full sequence. The case study regards this end-to-end agentic workflow as the biggest leap.

**Save recurring work as an agent.** A workflow can be stored as a repeatable agent that runs continuously, recognizes when a scenario repeats and deploys the workflow.